**Glossary: five terms in Claude Managed Agents, with their Ruby forms**

The calls below come from the Ruby SDK and sit in its `client.beta` namespace. An *agent* is the reusable object that holds a model, system prompt and tools, and a *session* is a run started against it.

**Version.** One fixed state of an agent. A version is immutable, so an update that alters the agent, such as a reworded system prompt, adds a new version and leaves the earlier one as it was. The history can be printed like this:

```ruby
client.beta.agents.versions.list(agent.id).auto_paging_each do |version|
  puts "Version #{version.version}: #{version.updated_at.iso8601}"
end
```

**Archive.** The operation `client.beta.agents.archive(agent.id)`. Its return value carries `archived_at`, a timestamp that formats with `.iso8601` just as `updated_at` does.

**`auto` permission policy.** A policy for tool calls under which a call can pause for approval. The name does not promise that everything runs unprompted. The event loop that streams the session supplies the answer. For a run that no person is watching, that answer is `deny`, and a loop must never reply `allow` to every paused call.

**Stream-first.** The ordering in which `client.beta.sessions.events.stream_events(session.id)` is called before a user message is sent. A stream delivers only the events that occur after it opens, so the reverse order can lose whatever happened in the gap.

**Trace link.** A URL assembled from the ID of a session that has been created:

```ruby
"https://platform.claude.com/workspaces/default/agents/sessions/#{session.id}"
```

The `default` segment fits an API key in the Default workspace. For a key in any other workspace, that workspace's ID takes its place.